`externalEditorContext`, `leftArrowOpensAgents`, `prStatusFooterEnabled` and `showNotificationPreviews` are Claude Code keys with global config scope, meaning they are stored in `~/.claude.json`. Claude Code ignores each of them in `settings.json`. This example changes all four from their defaults (`showNotificationPreviews` requires v2.1.348 or later):

```json
{
  "externalEditorContext": true,
  "leftArrowOpensAgents": false,
  "prStatusFooterEnabled": false,
  "showNotificationPreviews": false
}
```